The developer of a market research dashboard has Claude categorize survey answers in the background. The product manager asks a simple question: if the answers go in on Monday evening, when can analysts see the categories?

With the Message Batches API, Claude Platform's feature for processing many Messages API requests asynchronously, the system works through each batch as fast as possible, and most batches complete within 1 hour. Results become accessible when all messages have completed or after 24 hours, whichever comes first. A batch that has not finished processing within 24 hours expires.

One hour is the typical case and 24 hours is the cutoff. The developer can tell analysts that categories usually appear the same evening, while building the dashboard to tolerate a wait until Tuesday evening and to handle work that expired.